Two colleagues at an online retailer both see `Google Cloud credentials expired or invalid` in Claude Code, a 401 from Google Cloud's Agent Platform. Ravi signs in through his browser, while Elke uses a key file. Ravi's fix does nothing for Elke, because the steps depend on how each person authenticates.

Ravi uses application default credentials. He runs the `gcpAuthRefresh` command named in the message, or this command, completes the sign-in and retries:

```bash
gcloud auth application-default login
```

Elke uses a service account key file, so she confirms that `GOOGLE_APPLICATION_CREDENTIALS` points at a valid key.

Two exceptions apply to both of them. If the hint says credentials are managed by this environment, they retry or contact their administrator. If `CLAUDE_CODE_USE_ANTHROPIC_GOOGLE_CLOUD` is set, they follow the steps for Claude Models on Google Cloud (Anthropic managed) instead.